**Who in the lab should apply?**

Hana is a second-year graduate student in a robotics lab at an accredited university. She has heard that research groups can get Claude cheaply and is ready to fill in the form herself on behalf of her labmates.

The application belongs to the professor who leads the lab. The Claude Team plan for scientists, a discounted Team subscription, accepts applications from principal investigators (PIs) or equivalent at accredited universities and nonprofit research institutes. They must work in the natural sciences, mathematics, computer science, engineering, or related fields, and eligibility as PI is verified at sign-up.

Hana still gets access through the group. Once verified, the PI can add members, including postdocs, graduate students, and researchers. Her useful step is to send her professor the program page, claude.com/programs/team-plan-for-scientists.